**Q: I saw something called Deel while browsing Claude add-ons. What is it, and what does it hook up to?**

Deel appears in the plugins section of the Claude marketplace, under the tagline "Manage your global workforce, right in Claude." The plugin connects Claude to your Deel account, and through that connection you can take action across your entire global workforce from within Claude. Deel's marketplace page has an "Add to Claude" link and lists the plugin's tools by name, among them `create_a_new_contract`, `calculate_take_home_pay` and `create_time_off_request`.